To stop a Python Agent SDK run when the sandbox fails its startup check, so that commands do not continue unsandboxed, set `failIfUnavailable` to `True` in the sandbox settings. The failure then surfaces as a `ResultError` raised by `query()`, with the reason in its `errors` list. Put the `async for` loop inside `try` to catch it, on Python Agent SDK 0.2.140 or later.

```python
from claude_agent_sdk import query, ClaudeAgentOptions, ResultError

options = ClaudeAgentOptions(sandbox={"enabled": True, "failIfUnavailable": True})


async def main():
    try:
        async for message in query(prompt="Build and test my project", options=options):
            print(message)
    except ResultError as e:
        for reason in e.errors:
            print(reason)
```